**Starting from zero: our product has no Claude login at all. What kind of OAuth app do I need so users can sign up from our connector?**

Create a new app in the Claude Console and make it a confidential client. That's the path when your product doesn't support signing in with Claude yet. Your authorization server will need a way to authenticate as the app, such as a client secret.

The answer differs for a product that already supports signing in with Claude. In that case, open the existing sign-in app and use it for the connector. That holds even when a separate app exists for Linked billing. Take the first case that fits your product, and note that signing in with Claude is a Beta Service.